**Questions and answers: scoping an environment variable secret in Claude Managed Agents (beta)**

The Python code below stores a Notion key as an `environment_variable` credential in a vault, which is one end user's set of credentials.

```python
env_credential = client.beta.vaults.credentials.create(
    vault_id=vault.id,
    display_name="Notion API key for sandbox",
    auth={
        "type": "environment_variable",
        "secret_name": "NOTION_API_KEY",
        "secret_value": "ntn_your-secret-here",
        "networking": {
            "type": "limited",
            "allowed_hosts": ["api.notion.com"],
        },
    },
)
```

*What does the agent find in `NOTION_API_KEY`?* It finds an opaque placeholder. The real value replaces the placeholder at egress, as the request leaves. A CLI, SDK or API call that sends the value verbatim can authenticate this way.

*What does `allowed_hosts` do here?* It names the outbound hosts for which substitution may happen, in this case only `api.notion.com`.

*Why use `limited`?* Restricting domains is strongly recommended, because the key then can't be shared with unauthorized hosts. The alternative, `"type": "unrestricted"`, is for callers whose domains you can't enumerate beforehand.

*Does listing the host open the network path to it?* No. Whether the agent may reach a domain is set on the environment. For the request to succeed with the secret in it, the environment and the credential must each include `api.notion.com`, through `unrestricted` networking or an explicit `allowed_hosts` entry.

*Can `secret_value` be fetched later?* No. The field is write-only and is absent from every API response.

*Does this work in a self-hosted sandbox?* Not yet. Running a proxy of your own that substitutes real secrets for placeholders at egress gives the equivalent result.